Expanding Claude Cowork across teams after a pilot starts with two selection criteria. Administrators should prioritize teams whose work regularly produces deliverables, meaning reports, analyses, decks, and formatted documents. Those teams should also already work in tools that have connectors available in claude.ai, a connector being the link that lets Claude retrieve data from an app and act within it. Claude Cowork is Anthropic's product for delegating multi-step tasks and receiving finished work.